A developer building a sales-forecasting tool notices that Claude's calls to her internal MCP server will cross a third party's network. She considers encrypting tool arguments and results herself before they travel.

MCP tunnels on Claude Platform (research preview) cover this with inner TLS. It is a second TLS handshake, carried inside the tunnel's plaintext WebSocket stream, between Anthropic's back end and the proxy, the routing container that she runs in her own network.

During the handshake the proxy presents a server certificate signed by a certificate authority (CA) that she registered on the tunnel. She alone holds the private key, so the transport provider cannot read request or response payloads. What she needs in place is a CA registered on the tunnel and a server certificate, signed by that CA, for the proxy.